**`provider_config` for an AWS KMS external key**

`provider_config` tells `client.beta.organization.external_keys.create` which key to register as a customer-managed encryption key (CMEK) in the Claude Admin API. For AWS KMS it holds `"type": "aws"` and the key's ARN under `kms_arn`. It is passed together with `display_name` and `geo`, as in this Python SDK call. On Claude Platform on AWS the client differs.

```python
key = client.beta.organization.external_keys.create(
    display_name="prod-key", geo="us",
    provider_config={"type": "aws", "kms_arn": "arn:aws:kms:..."},
)
```